The data-context-extractor skill in Anthropic's Data Analyst plugin generates a folder named `[company]-data-analyst/` with this structure:

```
[company]-data-analyst/
├── SKILL.md
└── references/
    ├── entities.md          # Entity definitions and relationships
    ├── metrics.md           # KPI calculations
    ├── tables/              # One file per domain
    │   ├── [domain1].md
    │   └── [domain2].md
    └── dashboards.json      # Optional: existing dashboards catalog
```

SKILL.md sits at the top level, and the company's entities, metrics and per-domain table files live under `references/`. The catalog of existing dashboards, `dashboards.json`, is marked optional.